Wen's scoring script compares her agent's reply to the expected answer with string equality. A reply that names the right person in a full sentence is marked wrong.

For single-answer questions such as BrowseComp's, the Claude Cookbook's agentic search harness (Python SDK, Messages API) uses a model as judge. The judge returns one letter: A for correct, B for incorrect, C for abstain. Accuracy is the fraction of "A" verdicts.

```python
from utils.agentic_search import grade_browsecomp

GRADER_MODEL = "claude-opus-4-6"
bc_grade = grade_browsecomp(client, GRADER_MODEL, SAMPLE_QUESTIONS[0], result["text"])
print(bc_grade)
```

Here `client` is the Anthropic client, the third argument is a question row from the notebook's demo set, and `result["text"]` is the agent's final text. The returned dictionary holds `example_id`, `extracted_answer`, `grader_letter` and `accuracy`. In the notebook's demo, a `claude-sonnet-5-5` answer earned `'grader_letter': 'A'` and `'accuracy': 1.0`. The grader model stays fixed so that scores remain comparable across tested models.